A team that wants changes to Security posture attestations to appear in its security information and event management (SIEM) system can get them from the Activity Feed in Anthropic's Compliance API. An attestation is an organization's saved value for a security control on the Security posture page. The feed reports changes to those values as activities, and the type to look for is this one:

```json
"type": "org_security_control_attestation_updated"
```